# A turn and a job have different lifetimes

Async tools on the Claude API separate two things that an ordinary tool loop treats as one: Claude's turn and the work that Claude asked for. On a model that supports async tools, an application can answer a slow custom tool call with a *running result*, a `tool_result` block with `"status": "running"`, and deliver the output afterward in a *late result*. Between those two moments the call is running, and the conversation goes on around it.

During that period Claude can finish its turn. It might have the outcome of one call to report while a second call is still busy, or it might be replying to the user. The response has a `stop_reason` of `end_turn` and contains no tool call. This is ordinary conversation flow, and the job is still unfinished.

The consequence falls on the loop's exit condition. A loop that quits at `end_turn` leaves the call's result unsent forever. The right test is whether any call is still running, and the loop continues until none is.

Because Claude made no call to the wait tool, there is nothing to answer. The application waits until a running call has something to send and then posts a `user` message holding the late results. Those results can make up the entire message, with one exception: the response that ended the turn was empty, meaning that its `content` had no blocks. An empty response is left out of `messages`, and the result then follows the separate procedure for a response that was left out.

The waiting needs a bound that the application chooses. Set it above the time that the slowest tool takes, and end the running calls when it passes.